Three months after setup, a compliance manager's company enters a new line of business, and some of her original answers no longer fit. She wants to know whether she must start over. The regulatory-legal plugin in Anthropic's claude-for-legal repository keeps its configuration in a plain-text file that she can read and edit directly:

```
~/.claude/plugins/config/claude-for-legal/regulatory-legal/CLAUDE.md
```

Editing the file suits a quick change. For larger ones, the setup interview takes options:

```
/regulatory-legal:cold-start-interview --redo
/regulatory-legal:cold-start-interview --redo <section>
/regulatory-legal:cold-start-interview --check-integrations
```

The first runs a full re-interview, the second re-interviews one part, and the third re-checks what is connected. Since only part of her setup is out of date, she can redo that one part and leave the rest as it is.